**Q: I finally got a process working well with Claude in Office, and I'd love for my teammates to run it the same way I do. Is there some way to package it up?**

There is, and it is called a skill. In Anthropic's Claude for Microsoft 365, a skill is a saved process, and Anthropic presents the feature as "Turn workflows into Skills." When a process is right, you save it as a skill. Your team can then use that skill the same way in all four apps that the product covers: Excel, PowerPoint, Word, and Outlook.